**An error that points to command or http hooks in Claude Code**

An agent-type hook that used to run on permission requests may, after an upgrade, produce an error recommending command or http hooks. The behavior dates from Claude Code 2.1.280 (September 22, 2026). Running the agent hook had no effect on the decision, since nothing it answered was able to approve or refuse the request, so the release stopped running it at that point. To allow or deny requests from a hook, use the command or http type. The hooks concerned are `PermissionRequest` hooks.